The `org:admin` OAuth access token is the credential that the Claude API's beta federation rule workspace endpoints (add, list and remove) require. It can be obtained in two ways. One is running this command:

```
ant auth login --scope org:admin
```

The other is a workload identity federation (WIF) rule. Admin API keys do not work for these three endpoints.